Priya runs sales operations at a small software firm, and her team already does much of its work in Cowork. She wants contact and company data available there without a long setup project, and she asks whether a ready-made connection to a contact database exists.

The Claude marketplace lists a plugin called RocketReach. It provides an integration with the RocketReach MCP server, which the listing describes as "one-click", and it is meant for two products: Claude Code and Cowork. Because Cowork is one of the two, it fits Priya's team, and a developer colleague who prefers Claude Code is covered by the same plugin. To get it, she opens the RocketReach page at https://claude.com/marketplace/plugins/rocketreach and selects the "Add to Claude" button, which opens in a new tab.